**Coordinate output in Claude vision: absolute, post-resize, approximate**

Coordinate output from Claude vision, on Claude Opus 5.6 and every other Claude model, has three properties. Bounding boxes and points come as absolute pixel values. Those values are measured on the image Claude processes after any resizing, which may differ from the uploaded file. They are also approximate. To align them with the original, either resize the image before sending it or rescale the returned numbers, and verify the results before depending on them.